Mei is building a chat window where an open-source project's maintainers can ask Claude about their GitHub data. A typical question is "What open pull requests are there across all my repositories?" Claude needs tools that can access GitHub's API to answer it, and Mei does not want to spend her volunteer evenings writing them.

A GitHub MCP Server covers this. Model Context Protocol (MCP) is a communication layer that gives Claude context and tools, and an MCP Server is a wrapper around an outside service. Mei connects her chat app's server, acting as the MCP Client, to the GitHub MCP Server. Each tool there, such as `get_repos`, consists of a schema plus a function that calls GitHub. Her server talks in both directions with Claude and with the MCP Server, and she skips writing the GitHub integration tools herself.